**Can the Claude API sort incoming help desk messages so they reach the right queue? If so, what does the project look like from start to finish?**

Yes. The task is called ticket routing: Claude reads a customer support ticket and classifies it by intent (what the customer wants), by urgency, and by other criteria that matter to your team. Those labels then determine where the ticket goes.

The work has two stages. First, you write a classification prompt that tells Claude how to label tickets, and you deploy it. Second, you evaluate how well tickets are being routed and improve the routing based on what you find. Plan time for both stages, because deployment of the prompt is followed by evaluation.